**Q: I just started as a junior analyst and my team works in spreadsheets all day. Can the Daloopa plugin for Claude put together a financial model in Excel for me, and which skill would I want?**

The skill to look for is `build-model`. The Daloopa plugin's listing in the Claude marketplace describes it as "Build a multi-tab Excel financial model," so the output is an Excel workbook with the model spread across several tabs.

One other Daloopa skill also has Excel in its description: `comp-sheet` builds an industry comp sheet Excel model with deep operational KPIs (key performance indicators). For a general multi-tab financial model, `build-model` is the match among the plugin's six listed skills.